`Created new tab with tab_id: tab-3, URL: about:blank. It is now the current tab.` is a message Claude can receive while using the browser use tool (`browser_toolset_20260801`). The Claude API builds it from whichever entry in your `browser_state` tab report is marked `active: true`, and it answers a successful `new_tab` call. Two shorter messages draw on the call's own `input.tab_id` instead: `Switched to tab {tab_id}` follows a successful `switch_tab`, and `Closed tab {tab_id}` follows a successful `close_tab`.